A check-in is the way Claude Code follows up on a `/goal`, the completion condition Claude works toward, when background work is holding up its evaluation. The first one falls due once subagents or background shell commands have kept the goal waiting for 30 minutes, which is the default first interval. In it, Claude Code names the tasks still running and asks Claude to read their output, keep waiting on tasks that are progressing, and fix or stop any that are stuck. Check-ins require Claude Code v2.1.234 or later.